**Reviewing a pull request for Claude Managed Agents: the agent definition has an MCP server URL but no credentials anywhere. Did the author forget them?**

Probably not, because that is the intended layout. Managed Agents (the `client.beta` namespace in the Python SDK) splits an MCP connection between two objects. The agent, which is the reusable configuration, names the server and gives its URL in `mcp_servers`, with no auth details. Credentials live in a vault, a store of credentials for MCP server URLs, and each session attaches vaults through `vault_ids`.

Look for this where the session is created:

```python
session = client.beta.sessions.create(
    agent=agent.id,
    environment_id=environment.id,
    async_tools={"type": "enabled"},
    vault_ids=[vault.id],
)
```

If that call has `vault_ids` and the vault holds credentials for the URL the agent declared, both halves are present.